Deleting a chat in a Claude Team or Enterprise organization doesn't make Claude forget what it saved from that chat, whether a person removes the conversation or a retention period does. A member who wants a saved item gone has to delete that individual memory, which is possible while memory is on. These saved items are called memory entries, and they are encrypted at rest.